A scheduled job that stays silent at its due time in Claude Code may be held back by an interruption. Between the moment the user stops a turn and their next input, such as a message at the prompt, jobs that a mod set up with a tool such as CronCreate don't start turns (Claude Code v2.1.304 or later). For a recurring job, the run that fell in this gap is lost while the schedule itself survives. For a one-time job, the run is delayed until after the input arrives. No rescheduling or retry code is needed in the mod.